A regulatory affairs specialist wants starting language on how long documents are kept for a product that may be marketed one day or may be dropped from development.

The template in Anthropic's clinical-trial-protocol skill (FDA-Clinical-Protocol-Template.md, anthropics/healthcare repository) offers example text in section 10.1.9.2, provided as a guide to customize as needed. It says study documents should be retained for a minimum of 2 years after the last approval of a marketing application in an International Conference on Harmonisation (ICH) region and until there are no pending or contemplated marketing applications in an ICH region, or until at least 2 years have elapsed since the formal discontinuation of clinical development of the study intervention (the drug, biologic or device). The documents should be kept for a longer period if local regulations require it. He can use this wording as written or tailor it to his protocol.